A retail chain's analyst tool needs Claude costs for support work in either the north or the south region. The developer currently runs one request per region and merges the results.

One request to the Usage and Cost Analytics API can express this with project tag filters (beta, header `analytics-usage-cost-2026-08-24`). A project tag is a key, such as `region`, with a value, such as `north`. Values under the same key combine with OR, and different keys combine with AND:

```
tags[claude_project][region][]=north
tags[claude_project][region][]=south
tags[claude_project][team][]=support
```

Together, these entries select usage where the region is north or south and the team is support.

A single request can filter by up to 20 tag values in total, counted across its keys, and this example uses three. If the tool lets an analyst choose a 21st value, the request returns a `400` error.